**Watching files whose names aren't known in advance**

*The files I want Claude Code to monitor differ per project, so I can't hardcode them in a FileChanged matcher. What's the approach, and is there a catch?*

Have a hook return `watchPaths`, an array of absolute paths, in its JSON output. That updates the FileChanged watch list dynamically.

The catch is startup: Claude Code launches the filesystem watcher only once something names a file to watch. You need to seed the list in one of these ways:

* a FileChanged group whose matcher names at least one file
* a SessionStart hook that returns `watchPaths`
* a CwdChanged hook (it runs when the working directory changes) that returns `watchPaths`

Matchers still filter which groups run, so omit the matcher on the group handling the dynamic paths.